**Q: Overlapping allow and deny paths in srt on Windows: which one wins?**

Anthropic Sandbox Runtime (srt) ranks the lists on Windows (alpha) the same way as on its other platforms. ACEs (access control entries) set directly on an object come before the ones it inherits, so an `allowRead` beneath a `denyRead` directory is readable. An `allowWrite` at or beneath a `denyWrite` path grants only `READ|EXECUTE`. An `allowRead` or `allowWrite` at or beneath a `credentials.files` entry grants nothing at all. When a single command brings its own deny in its `customConfig`, that deny ranks against the session's grants by these same rules.